**I have an AgentCore Runtime deployed and also an endpoint for it. Which identifier does a Claude Managed Agents session want, and in what field?**

Either one works. When you create a session in Claude Managed Agents on Amazon Bedrock (beta), set `environment_id` to an Amazon Resource Name (ARN). The ARN of your Amazon Bedrock AgentCore Runtime is valid, and so is the ARN of one of its endpoints. The session's tools then run in a sandbox in your AWS account.

Despite the field's name, you don't create an environment first, because Amazon Bedrock has no environments API. The ARN itself selects the sandbox, and you choose it for each session. The field is `environmentId` in Java, `environmentID` in PHP, and `EnvironmentID` in C# and Go.